A `completed` MCP task can still hold an error. Some request types report problems inside their own results, and SEP-1686 (the Model Context Protocol Tasks proposal, created 2025-10-20, covering the `2025-11-25` specification's experimental tasks feature) says that tasks wrapping them should finish as `completed`. The requestor finds the error information in the result, which keeps the shape the original request would have returned without a task. The proposal's example is a tool invocation through `tools/call` whose result sets `isError: true`.